A product designer who also commits code keeps the team's conventions in a folder named `Design Docs`. Out of shell habit, she wraps the path in quotation marks when referencing it from the assistant's instruction file, and the conventions are not picked up.

In Claude Code, a CLAUDE.md file imports another file with the `@path` syntax, which loads that file into context alongside it. Paths containing spaces need a backslash before each space. Quotes don't work: a quoted path isn't imported at all, whether or not it also has the backslashes. She removes the quotation marks and escapes the space:

```text
- API conventions @Design\ Docs/api-conventions.md
```

A folder name with two spaces would need two backslashes, one ahead of each space.